`tool_use_result` is the field of a Python Agent SDK `UserMessage` that holds a tool's structured output. It is found on the message that carries the tool's result block. For `TaskCreate`, the task-tracking tool that adds a todo, the value is a plain dict shaped `{"task": {"id": ..., "subject": ..., "description": ...}}`. An application reads the new task's ID from `task["id"]`, since the `TaskCreate` input doesn't include it. The TypeScript Agent SDK documents the same shape as `TaskCreateOutput`.

```python
task = (message.tool_use_result or {}).get("task") or {}
if task.get("id"):
    print(task["id"])
```